**Q: Where does Claude for Small Business run, and how do I set it up?**

Claude for Small Business runs in Claude Cowork, Anthropic's desktop app where Claude works directly with your files and connected tools. Setup takes four steps. You install the Claude for Small Business plugin. Next, you start onboarding, either by asking Claude to "help me get set up" or by running this command:

```
/smb-onboard
```

After that, you connect the tools your business already uses, and finally you pick a first task for Claude to take on.